A wedding-planning app is shelving its internal events dashboard until next season, and the founder asks whether the recording behind it can be stopped for the winter and picked up again in spring.

It can, on two conditions: the organization is a standalone Claude Console organization, and it does not have Enterprise Frontier Safeguards. In that case an organization admin turns off the **Compliance API** toggle in Claude Console.

Events that the Activity Feed, the Compliance API's record of organization activity, has already captured are not deleted. Recording resumes once the Compliance API is turned back on.

The cost is the winter itself. Activity that goes unrecorded while the Compliance API is off cannot be recovered later, so the spring dashboard will show a permanent gap. The disable itself and Access Transparency events are exceptions that are still recorded. If the founder wants continuous history, the toggle should stay on.